A chief operating officer is deciding whether numbers from an AI conversation can go into the weekly planning meeting. She asks what such an answer would rest on. For the WisdomAI plugin, the Claude marketplace listing makes a direct claim: every WisdomAI answer is grounded in governed definitions, enterprise data and visible sources. The listing says this grounding makes an answer "trustworthy enough to run your business on." That judgment is the listing's own claim about the product. She can probe it in use, because the listing names tracing an answer to its definitions and sources as one use of WisdomAI in Claude, with the example prompt "Which definition of net revenue was used, and what data did it come from?"